**`starting_at` in the Claude Enterprise cost report**

`starting_at` is a required query parameter of `GET /v1/organizations/analytics/cost_report`, the Claude API's legacy cost report for Claude Enterprise organizations (API key scope `read:analytics`). It marks the inclusive start of the reported range and takes a timezone-aware RFC 3339 timestamp. Two lower bounds apply. The value cannot be earlier than 2026-01-01T00:00:00Z, and on the first page it must fall on a UTC day no more than 456 days before the current UTC day.

```
GET /v1/organizations/analytics/cost_report?starting_at=2026-03-01T00:00:00Z
```